Claude's training data has four sources that may contain personal data, as Anthropic lists them for users of consumer products such as Claude Free, Pro and Max. The first is publicly available information on the Internet. The second is datasets that Anthropic obtains under commercial agreements with third-party businesses. The third is data provided by Anthropic's users or by crowd workers. The fourth is data that users allow Anthropic to use to improve Claude, such as their chats and coding sessions.